**Where a retry is sent from can block fallback credit**

Limited networking in a sandbox prevents code inside it from redeeming a refusal's credit token. A script in that environment that retries a refused request on another model, token attached, gets a 400 `invalid_request_error` from Claude Platform's fallback credit beta (`fallback-credit-2026-07-01`):

```text
fallback_credit_token: cannot be redeemed from a sandbox with restricted network access; retry without it
```

The script's way forward is to omit the token and issue the retry again.